A retail chain opens and closes offices often, and a network engineer is automating updates to the list of IP addresses allowed for its Claude Enterprise organization. The job fetches the current list, adjusts it, and saves the result. Having learned from other integrations that write permissions don't include reading, the engineer expects to request two scopes.

Here one is sufficient. On an Enterprise Admin API key, write and delete scopes generally don't cover read endpoints, so `write:plugins` must be paired with `read:plugins` to read. The sole exception is `write:ip_allowlist`, which can both read and replace the organization's IP allowlist. The sync job therefore works with `write:ip_allowlist` alone. A separate monitor that only looks at the list can use `read:ip_allowlist`. The Admin API IP allowlist endpoints are in beta.